**Retrieving and encrypting Claude sessions from Docs, Sheets, and Slides**

Enterprise admins who want a record of the prompts, responses, tool calls, and edits from Claude sessions in Google Docs, Sheets, and Slides can get it from the Compliance API. The endpoints and Compliance Access Keys are the ones used for Claude for Microsoft 365. Encryption of Anthropic-stored conversation data under the customer's own key happens without additional setup through customer-managed encryption keys, or CMEK. Both controls cover the Claude for Google Workspace beta on Enterprise plans.